Any adjustment meant to speed up a Claude API application can backfire. Reworking how an agent loops over its calls might lengthen the task, a display setting might delay the first text, and caching might save too little to notice. Answer quality needs checking as well, and that takes an eval. A project that has no eval to test answers against can get one built by running `/claude-api build-eval`.